# Code review: a shader backdrop mod for Claude Code

This change adds an animated backdrop to the Desktop app's Code tab through the `Shader` element, which needs Claude Code v2.1.326 or later. The mod's JavaScript is in `hooks/register.js` and the shader, the GPU code that colors each pixel, is in `hooks/glow.ts`. Five comments follow.

**1. `module` comes from a variable.**

```javascript
return Shader({ module: shaderPath, values: { x, y }, children: [Svg({ source, alt })] })
```

The `module` prop has to be a string literal, and its path is relative to the file that draws the element. From `hooks/register.js`, write `module: './glow.ts'`.

**2. The distance skips `vec2()`.**

```typescript
const d = length(pixel.point - pointer.at)
```

Subtracting two positions does subtract their x and their y, in points, but the result is typed as a plain number. Mark it as a position again: `length(vec2(pixel.point - pointer.at))`.

**3. The returned color isn't premultiplied.**

```typescript
return vec4(color, alpha)
```

A pass returns red, green and blue already multiplied by alpha. Change it to `return vec4(color * alpha, alpha)`.

**4. The click position is upside down.**

```javascript
x = e.x
y = e.y
```

In the `ui.pointer` event, `e.x` and `e.y` go from `0` to `1` from the backdrop's top left. The shader compares them with `pixel.uv`, which uses the same scale but starts at the bottom left. Send `e.x` and `1 - e.y`.

**5. The shader imports a helper file.**

```typescript
import { falloff } from './helpers.ts'
```

Shader files are a subset of TypeScript that rules out imports from other files, along with `while` loops and recursion. Drop this import, and look up the available functions under `claude-code/shader` in the type definitions that the CLI provides.